A peer mentor at a university careers desk, Tomás keeps hearing "Can AI help with my career stuff?" and wants a simple way to split that vague question into parts.

The lesson "AI in career planning," part of Claude Academy's AI Fluency for Students course, gives him three areas, each with its own division of labor:

- **Career mapping:** the AI provides information, and the student provides self-knowledge and values.
- **Skill building:** the AI acts as a coach for developing specific capabilities.
- **Job searching:** the AI helps with research and practice, while the student maintains authenticity.

Tomás can now sort his visitors. A student unsure of her direction needs career mapping, one who lacks a particular capability needs skill building, and one preparing applications is in job searching. In each case he can explain what Claude or another AI contributes and what remains the student's part.